**The Mantle model lineup and inference profile IDs**

Mantle, an Amazon Bedrock endpoint that Claude Code can use, has its own model lineup, separate from the standard Amazon Bedrock catalog. As a result, inference profile IDs don't work on Mantle. This ID is an example of one that fails there:

```text
us.anthropic.claude-sonnet-4-6
```

When a model isn't served on Mantle, the endpoint returns a `400` naming the model ID. Without a gateway, one fix is a Mantle-format ID that Mantle serves.